# Code review: the transport in an MCP Registry `server.json`

A teammate is publishing a remote Model Context Protocol (MCP) server to the MCP Registry, which is currently in preview. The draft `server.json` lists a single remote:

```json
"remotes": [
  { "type": "sse", "url": "https://analytics.example.com/sse" }
]
```

**Comment 1: the shape is right.** Remote servers are declared in the `remotes` array, each entry with a `type` for the transport and a `url` for the endpoint.

**Comment 2: the transport should change.** `type` accepts `"streamable-http"` or `"sse"`. SSE is deprecated, and remote servers should use Streamable HTTP. With no existing clients relying on SSE, the whole file can be this small:

```json
{
  "$schema": "https://static.modelcontextprotocol.io/schemas/2025-12-11/server.schema.json",
  "name": "com.example/acme-analytics",
  "title": "ACME Analytics",
  "description": "Real-time business intelligence and reporting platform",
  "version": "2.0.0",
  "remotes": [
    {
      "type": "streamable-http",
      "url": "https://analytics.example.com/mcp"
    }
  ]
}
```

**Comment 3: SSE can stay for existing clients.** The author replied that some clients already connect over SSE. Supporting existing clients is the one reason to publish an `"sse"` remote, and it does not force a choice between transports. A server can offer both at the same time at different URLs, with one entry for each:

```json
"remotes": [
  { "type": "streamable-http", "url": "https://analytics.example.com/mcp" },
  { "type": "sse", "url": "https://analytics.example.com/sse" }
]
```

**Comment 4: check reachability before merging.** A remote server MUST be publicly accessible at its specified URL, so confirm that the listed endpoints can be reached publicly.